During a cleanup, Diego notices that nearly anyone in his agency's cloud account can copy the disks behind their self-hosted Claude Code setup. He assumed those disks held only an operating system.

They hold more. On the VM that runs the self-hosted Agent Proxy (public beta), the disk contains the proxy's keys and any secrets it stores, which is why that VM must be protected. The other machines need the same care. Disks belonging to runners, and to the orchestrator that starts on-demand runners, can contain the environment secret or the code and transcripts of other sessions.

Diego's task therefore covers three kinds of disk: proxy, runner, and orchestrator. One part of it is removing the right to read or copy disks, snapshots, or VM images from every identity that sessions can use in the cloud projects or accounts hosting these machines.